Count the added hosts, and not just the install itself, when listing tokens to retire from a Claude Enterprise MCP tunnel that was used in error. A token that a Docker Compose added host used there belongs on the list beside the install's own. Strike off any token that an install of that tunnel still relies on, then hand the remainder to an Owner, who works from that tunnel's page. This is the token part of step 3, **Revoke credentials on the wrong tunnel**.